**Getting reasoning and JSON-only output together**

An application may need Claude to work through a problem and still return text that consists purely of JSON. The Claude API supports both in one request. Claude's working happens in thinking, configured through the `thinking` field, while the text block is reserved for the JSON result. The setting that shapes that text block is `output_config.format`, and it is compatible with thinking.